A business school lecturer is preparing a case on an older software firm that changed how it operates. She wants her students to know the size and history of the firm before they judge its results, since lessons from a two-year-old startup may not carry over.

Anthropic's "Voice of the CEO" customer story on Canto gives her that profile. Canto makes digital asset management software, which thousands of organizations use to organize, find, and share their brand content. The company was founded in 1990, is backed by JMI Equity, and has about 260 employees. Its age bears on the case: CEO Wain Kellum speaks of Canto as "a legacy company that wasn't designed agentically from the start." The story is titled "Canto rebuilds its operating model around agents with Claude."